Marisol manages a small property rental office, and much of her week goes into PDFs: leases that need a corrected line, notices she has to write up, and a pile of files she struggles to keep in order. She already uses Claude for drafting and wonders whether it can handle the documents themselves.

PDF.net, a plugin listed in the Claude marketplace, is made for this kind of work. It connects pdf.net to Claude, so a user can edit, generate and organize PDFs from a chat. Its listing sums it up as "Generate and edit pdfs." Marisol can add it with the listing's Add to Claude button and then ask in conversation for an edit to an existing PDF, a new document, or a tidier library.